**Do I have to work out each Claude Enterprise member's real limit myself by merging group, seat tier and org settings?**

No, the Spend Limits API resolves it for you. Call:

```
GET /v1/organizations/spend_limits/effective
```

The results cover every current member of your Claude Enterprise organization, and each member's row gives three things: the effective spend limit, meaning the one that applies after inheritance and overrides are resolved; the `source`, which is the level that limit came from; and the period-to-date spend, which is what the member has spent since the current period began.

Members who only inherit a limit are included alongside those with a per-user override. The call needs an Enterprise Admin API key with the `read:spend_limits` scope.